The `knowledgeBases` array in `ChatArea.tsx` is where the Claude Customer Support Agent quickstart registers its Amazon Bedrock knowledge bases. It has the type `KnowledgeBase[]`, and each entry pairs an ID with a name:

```typescript
const knowledgeBases: KnowledgeBase[] = [
  { id: "your-knowledge-base-id", name: "Your KB Name" },
  // Add more knowledge bases as needed
];
```

More than one knowledge base can be listed. The application uses the listed knowledge bases for context retrieval during conversations.